**Q: I saved the new attribute mapping for our Claude SCIM app in Entra, the regular sync has run, and the emails are still the old ones. Do I just keep waiting?**

No. An incremental sync won't update emails after an attribute mapping change in Microsoft Entra ID, so you need a full restart of the provisioning cycle. Go to the Provisioning overview page of the Claude SCIM app, click Restart provisioning, and wait for the sync to complete. Then open the provisioning logs and verify that the emails now have the correct format. This step is required for Claude Enterprise plans and Console organizations that fix an email mismatch between SCIM provisioning and single sign-on.